# Who owns the work: Claude Tag compared with the earlier Claude in Slack

The earlier Claude in Slack was built around individuals. Each person linked their own claude.ai account, and the app answered as that person and used their connectors. Claude Tag, which replaces it under the same `@Claude` handle, has one identity for the team. Setup happens on the admin side, done once by an Owner, so the per-user setup of the earlier app no longer applies.

For people working in Slack channels, the change shows up as a change of ownership. A task handed to Claude Tag belongs to the channel where it was asked, not to the person who typed the request. Two things follow from this. First, steering is open: any participant can reply in the thread and redirect what Claude is doing. Second, the output remains in a place the team can see, so a colleague can pick it up later.

Authorship of code follows the same pattern. After the switch, code work from a channel is authored by the Claude GitHub App rather than as the user who requested it. Repositories connected through individual users' linked accounts don't carry over, so an admin has to configure GitHub access before code requests in a switched channel have anything to clone.

The shared identity applies to channels. One-to-one direct messages still run on the user's own claude.ai account, as they did before, and users who already linked an account keep that connection because it powers their DMs.